Thinking on Claude Platform, controlled by the Messages API `thinking` field, has stable status on seven platforms:

- Claude API
- Amazon Bedrock
- Amazon Bedrock (bedrock-runtime)
- Claude Platform on AWS
- Claude Models on Google Cloud (Anthropic managed)
- Claude Models on Google Cloud (Google managed)
- Microsoft Foundry

It is eligible for ZDR (zero data retention), with restrictions that apply to Covered Models.